A garden centre manager opens a generated price list in Word and finds the header row filled with black where he expected a pale colour.

The docx skill tutorial `docx-js.md`, part of the resume-generator demo in the anthropics/claude-agent-sdk-demos repository, addresses this with a rule it marks as critical: always use `ShadingType.CLEAR` when shading table cells with the `docx` JavaScript library, to prevent black backgrounds in Word. Shading is set on the `TableCell`, with a `fill` colour and a `type`. The tutorial's header cells use the fill `D5E8F0`:

```javascript
new TableCell({
  width: { size: 4680, type: WidthType.DXA },
  shading: { fill: "D5E8F0", type: ShadingType.CLEAR },
  children: [new Paragraph({
    alignment: AlignmentType.CENTER,
    children: [new TextRun({ text: "Header", bold: true, size: 22 })]
  })]
})
```

The manager's developer checks each shaded cell in the price list and sets its type to `ShadingType.CLEAR`, one of the names available after importing `ShadingType` from `docx`.